**Who makes the Stack Internal plugin for Claude, and what kind of plugin is it?**

Stack Exchange, Inc. makes Stack Internal. The plugin is listed in the Claude marketplace, where its tagline reads "Access trusted knowledge" and its category is Reference docs. Anyone sorting marketplace plugins by category should therefore expect Stack Internal under the Reference docs label. The listing names Stack Exchange, Inc. in its "Made by" field, so the company behind the plugin is the third-party developer and not Anthropic. An "Add to Claude" link, which opens in a new tab, also appears on the Stack Internal listing.